**The @ syntax with `${CLAUDE_PLUGIN_ROOT}`**

The @ file-reference syntax, combined with the plugin-path variable `${CLAUDE_PLUGIN_ROOT}`, lets a Claude Code plugin command load a configuration file or template bundled in the plugin, for example `@${CLAUDE_PLUGIN_ROOT}/config/deploy-config.json`. In the template example from the plugin-dev plugin's command-development reference, the command loads a report template and applies it to a file the user names as the first argument, referenced as `@$1`.

```markdown
---
description: Generate report from template
---

Use this template: @${CLAUDE_PLUGIN_ROOT}/templates/api-report.md

Generate a report for @$1 following the template format.
```